**`fallback_credit_token` in `stop_details`**

`fallback_credit_token` is a field in the `stop_details` of a Claude Fable 5 response that safety classifiers blocked. It holds a token only when the blocked request had a billable cached prefix; in every other case its value is `null`. Redeeming it on a Claude Opus 4.8 retry gets the cached prefix billed at the cache-read rate. Redemption belongs to client-side fallback only and is not part of the server-side `fallbacks` feature.